`after_id` is the cursor parameter for paging through Anthropic's Compliance API Activity Feed. In a Security posture read that uses `order=asc`, setting it to the previous page's `last_id` returns the next page of newer activities. Everything else in the query stays fixed for the run: the filters and `order` are the same on every page, and `created_at.gte` is computed at the start of the run, in UTC and URL-encoded.

```text
GET /v1/compliance/activities?{query}&after_id={last_id}
```